# Four mistaken assumptions about paused agents and their files

Pausing an agent on a self-hosted Claude Managed Agents server interrupts its running sessions and blocks new work. Operators sometimes read more into it than that, especially about `/workspace`, the volume that can hold a session's files.

**"A pause freezes everything, including the idle clock."**
It may not. A session's idle time can keep growing for the duration of the pause. A volume that looked safe on the first day may be past its idle limit by the time the agent is unpaused, and it can be lost soon afterward.

**"On Kubernetes, pausing restarts the retention period."**
That is true only in one case. The days counted by `dispatcher.retentionDays` return to zero if the dispatcher recorded the pause. With no such record, there is no restart, and idle time can count through the pause.

**"Nothing can be done about idle time that has built up."**
An administrator can reset it. The method is an update session request that alters no field, sent to every session that is idle or `paused`. Timing matters for a paused agent: hold off until the status has moved from `pausing` to `paused`, and send the requests as the last step before unpausing.

**"Every session's files outlast its sandbox."**
Sessions without a `/workspace` volume have nothing that outlasts it. Their files disappear along with the sandbox, and a pause ends the sandboxes of the agent's sessions, even the idle ones. An idle-time reset has no volume to keep in that case.